An analyst named Oksana notices that her team's Messages API calls report far more output tokens than the short answers suggest. She wants to know how much of the total went to thinking.

The OpenTelemetry span `anthropic.messages.create`, emitted for Messages requests by the Claude API and the Anthropic SDK, carries an integer attribute for this: `gen_ai.usage.reasoning.output_tokens`. It counts the thinking tokens.

Two rules keep her arithmetic right. First, thinking tokens are part of the output tokens, so adding this attribute to `gen_ai.usage.output_tokens` would count them twice; it is a share of that total. Second, the attribute is absent when thinking tokens aren't counted separately from the other output tokens, for example on a model whose responses don't have details for the output tokens. Oksana therefore reads a missing value as "not broken out" instead of zero.